**Adding a second project after the first one works**

A game studio generates character dialogue with Claude from a Google Cloud project used for prototypes. Launch is near, and the production backend lives in a different project. The developer is unsure whether he must go through the whole purchase again.

Account setup for Claude Models on Google Cloud (Anthropic managed), the Anthropic-run Claude API reached through a Google Cloud project, consists of four steps:

1. Subscribe in Google Cloud Marketplace.
2. Enable the services.
3. Set up your Anthropic organization.
4. Open the Claude Console.

For an additional project, the sequence restarts at step 2, so the Marketplace step is not repeated. In the production project he enables `claude.googleapis.com` and `anthropic-managed-claude.cloudpartnerservices.goog`, then carries on with steps 3 and 4 in that project.